Claude's per-message form of effort suits workloads whose effort sweep produced a mixed curve, meaning some tasks changed outcome between levels. Effort scales thinking and tool-call depth. With the per-message form, routine user turns run at the lower level and only demanding turns get more, while the cached prefix survives. It is not accepted everywhere on the Claude API, so check first. Hard turns are picked by task type, where the application knows it, or by a classifier whose cost and mistakes count. Validate the result on the eval.